An API key saved from the in-app configuration window of Claude Desktop on third-party (3P) is among the credentials that the app encrypts, and so is an OAuth token for a managed MCP server. The mechanism is the secure storage of the operating system. Not every credential gets this treatment: on Windows and Linux, the user's sign-ins to plugin servers and secret plugin settings entered in **Code** stay unencrypted.